While building an internal spreadsheet of the tools his team's plugins expose, a platform engineer wants a quick way to tell which entries belong to Sprinto.

The names make this easy. Every tool listed for the Sprinto plugin in the Claude marketplace starts with the lowercase prefix `action__`, with two underscores, followed by an action name in capitals:

```
action__ADD_POLICY
action__ADD_VENDORS
action__APPROVE_RISK_V2
action__ARCHIVE_ORG_EVIDENCE_REQUEST
```

Words inside the action name are joined by single underscores, and some names end in a suffix such as `V2`. He can record the pattern for the tools listed today, but Anthropic notes on the listing that it cannot verify that a developer's tools won't change, so the spreadsheet may need rechecking later.